**Reading Delete project failures**

*Writing error handling for Delete project in the Compliance API. Claude Enterprise, new projects experience (`is_coordinated` is `true`). How should I group the failures?*

Use three branches. A 403 corresponds to a delete refused by organization settings. A 409 means the project has sessions that block the delete, and in that case nothing is deleted. A timeout, a 429, or a 5xx belongs to the case of partial deletes and retries, where some sessions may already be gone. In that third branch, don't repeat a call whose response has the `x-should-retry: false` header. Otherwise, repeat timeouts and 5xx responses with backoff, and after a 429 wait at least `retry-after` seconds before repeating.